# Troubleshooting: a self-hosted Managed Agents session goes quiet

**Symptom.** You sent a message to a session on a self-hosted Claude Managed Agents server, and your event stream reader has stopped printing.

**First check.** Look at the session's status. Run `ant beta:sessions connect` with the session's ID, or open **Sessions** in the server's browser console. If the session is absent from the console, consider how it was started: sessions created with the server API key are visible there to administrators only.

**Cause 1: a tool call is waiting for your code.** A `session.status_idle` event whose `stop_reason.type` is `requires_action` signals a pause for a tool call. When the call is to a custom tool, or is a request to confirm a tool call, nothing except your code can answer it. The pause lasts until your code does.

**Cause 2: no worker has taken a call.** Built-in tools such as `bash` run on a worker that serves the session's environment. These calls normally go through without pausing the session. After about 3 minutes in which no worker takes the call, though, the session pauses with the same `requires_action` value. There is nothing for your code to send in this case. Leave the stream open, and the turn picks up again once a worker runs the call and returns its result.

**Cause 3: the server closed the stream.** Ten minutes without events is enough for the server to close a stream, and this can happen while the agent is still at work. A plain Python `for event in stream` loop does not reconnect by itself. A stream delivers only events that come after it opens, so simply opening a new one doesn't bring back events from the gap.